**The `image` block in a deployment's `user.message` event**

An `image` block carries image content in a `user.message` initial event sent through `POST /v1/deployments`, in the Claude API's beta Managed Agents. Its `source` has one of three types. Type `base64` needs `data` and a `media_type`, for example "image/png", "image/jpeg", "image/gif" or "image/webp". Type `url` needs the `url` of the image to fetch. Type `file` needs the `file_id` of a previously uploaded file.

```json
{
  "type": "image",
  "source": {"type": "url", "url": "https://example.com/chart.png"}
}
```